The Agent Sandbox controller, gVisor and NetworkPolicy enforcement are the three capabilities a cluster needs for self-hosted Claude Managed Agents, on top of Kubernetes 1.30 or later. Google Kubernetes Engine (GKE) supplies each one as follows:

* The Agent Sandbox controller comes from the Agent Sandbox add-on.
* Nodes that run gVisor come from a GKE Sandbox node pool.
* A network plugin that enforces NetworkPolicy is either Dataplane V2 or Calico.